The sample MCP server, mapped to the `echo` route in the proxy config, offers a target for verifying an MCP tunnel deployment on Claude Platform (research preview). Its routed URL is `https://echo.<your-tunnel-domain>/mcp`. Verification is end to end when the call is made from Anthropic's side to an upstream MCP server, meaning one of the servers listed under the proxy's `routes`, such as this sample.